**When exactly does `claude_plugin_downloaded` get logged? Only for Claude Code installs?**

It spans four apps: Claude in the browser, the Claude desktop app, Claude Code and cloud sessions. This Claude Compliance API activity means the archive of the plugin version a member was served was downloaded to install or update the plugin.

Two situations record it. `user_action` marks the member explicitly installing, updating or downloading the plugin. `first_delivery` marks the fetch that creates the member's install record, whether that is a background sync of a plugin distributed to them or their own first install. A member's own first install carries both records.

Re-syncs, fetches that only display the files in the browser, and later background-sync delivery of a plugin the member enabled in Claude aren't recorded.